**A newer version of the Claude model we use is out. Finance asked whether switching saves money, and I only have the per-token price list. Enough to answer?**

No. The figure to compare is cost per completed task, and a token price doesn't tell you that. A newer model version can push your cost per task up or down, so test the upgrade on your own tasks before you switch, and work out what each completed task cost on the old and the new version.

The odds lean in your favor for coding: in Anthropic's coding tests, most upgrades cost less per solved task. "Most" isn't "all," and those results are internal and directional, not guarantees. The same per-task comparison applies when choosing between tiers, such as Claude Sonnet 5.5 and Claude Opus 5.5.